Omar, a platform administrator at a logistics firm, is drafting a tagging scheme for the containers in which his company's agents keep memories. His draft has twenty tags, and one of them holds a long free-text note about the owning team.

The scheme has to shrink to fit the `metadata` limits of a memory store in Claude Managed Agents on Amazon Bedrock. After a change made through the beta Update a Memory Store endpoint, `POST /anthropic/v1/memory_stores/{memory_store_id}`, the metadata can hold at most 16 key-value pairs. Each key is 1 to 64 characters long, and each value is at most 512 characters.

The count applies to the result, and keys left out of a request keep their values, so they count too. On a full store, Omar makes room by setting an old key to `null`, which removes it:

```json
{"metadata": {"legacy_tag": null, "region": "emea"}}
```